When single-cell datasets were sequenced to different depths, depth can be supplied to scVI as a continuous covariate. The covariate is built with `adata.obs["log_counts"] = np.log1p(adata.obs["total_counts"])`. It is then passed as `continuous_covariate_keys=["log_counts"]` in the call to `scvi.model.SCVI.setup_anndata`, which also receives `layer="counts"` and `batch_key="sample"`. This is how the sysVI batch-correction reference of the scvi-tools skill, included in the bio-research plugin of `anthropics/knowledge-work-plugins`, deals with unequal sequencing depth.